**Tying a later Messages call to an earlier Skill run**

A user may send another question after Claude has run an Agent Skill, or the Claude Messages API may halt a long Skill operation with the `pause_turn` stop reason. In either situation the next request has to point at the code execution container used before, and the mechanism is identical. Take the ID that the previous response returned, available in Python as `response.container.id`, and set it as `id` inside `container`, keeping `skills` in that same object.

```python
container={
    "id": response.container.id,
    "skills": [{"type": "anthropic", "skill_id": "pptx", "version": "latest"}],
}
```